For a PDF that is already published online, base64 encoding is unnecessary when asking the Claude API for cited answers. The request can name the PDF's address, and the documented form of that reference carries no `media_type` or `data` field. This is the `url` type of `source` on the `document` block, written here in Python with a placeholder for the address:

```python
document_block = {
    "type": "document",
    "source": {"type": "url", "url": "<address of the PDF>"},
    "title": "Published Report",
    "citations": {"enabled": True},
}
```